Code that depends on a predictable page size when listing the threads of a Managed Agents session on Amazon Bedrock has to state that size itself, because the List Session Threads endpoint has no fixed default. The cap can be any number between 1 and 1000 results per page, and it is passed in the optional `limit` query parameter. This applies to the beta Managed Agents API of the Claude API. Asking for the largest page allowed looks like this:

```
GET /anthropic/v1/sessions/{session_id}/threads?limit=1000
```